**Can I paste a whole certificate bundle, key included, into `ca_certificate_pem` on `anthropic_beta_tunnel_certificate`?**

No. In the Anthropic Terraform provider, `ca_certificate_pem` takes a PEM-encoded X.509 CA certificate, and the value must contain exactly one certificate and no private-key material. Its maximum size is 8KB. A bundle of several certificates, or a file with a private key in it, does not meet those requirements.

Swapping the value later also has consequences: changing `ca_certificate_pem` to a different certificate replaces the resource, meaning Terraform destroys it and re-creates it. Because a tunnel with no certificate refuses MCP traffic, set `lifecycle { create_before_destroy = true }` when replacing a tunnel's only certificate.